**Python-only shop, no Node and no Bun on the machine. What does the claude-api skill's eval report look like for us?**

The skill's report builders run under `node` or `bun`, so with neither installed the deliverable becomes a markdown table computed from `results.jsonl`, the file of result rows that the eval runner writes. The table lists each case, its split, and the per-variant mean of the primary metric, averaged over the reps (repeated runs of a case) whose status is ok. Those are the same numbers a builder would have written to `trajectory/scores.tsv`. Give the trace file paths alongside the table so readers can open the transcripts. The missing runtime doesn't change the rule on HTML: you still don't hand-roll a page.